**Reference: The Tools in the Motion Creative Analytics Plugin**

Motion Creative Analytics, a Claude marketplace plugin that connects Claude to Meta ad data, provides 14 tools. Their exact names are:

- get_auth_context
- get_creative_insights
- get_demographic_breakdown
- get_workspace_brand
- get_workspace_competitors
- search_brands
- get_brand_by_domain
- get_inspo_brand_context
- get_inspo_creatives
- get_creative_summary
- get_creative_transcript
- get_glossary_values
- get_reports
- submit_feedback

Twelve of the names begin with get_. The two exceptions are search_brands and submit_feedback.

These tools sit behind the capabilities Motion describes for the plugin. According to Motion, the plugin analyzes creative performance across campaigns: it surfaces top-performing creatives, flags the ones in decline, and helps explain what is working and why. Motion also says the plugin supports research into competitor ad libraries for trends and inspiration, and that it gives access to demographic breakdowns, creative transcripts and performance reports.

Several tool names echo that description directly. The names get_demographic_breakdown, get_creative_transcript and get_reports match the three kinds of data Motion lists. The names get_workspace_competitors and get_inspo_creatives use the same words, competitors and inspiration, that Motion uses for the research side of the plugin.